`SYSTEM_PROMPT` in `config.py` is the starting prompt for the account-intelligence breakout of Anthropic's Agent SDK workshop. It is a dig-deeper prompt, one that sends the agent beyond the account record, and among its instructions are these three:

```
Review interaction history — support tickets, QBR notes, recent touchpoints
Check the sales playbooks for relevant signals — churn risks, upsell triggers
Don't just summarize the data — interpret it.
```

QBR stands for quarterly business review. With this prompt, the agent should flag the executive sponsor risk on account A-2201.